A sales trainer cut three outdated pricing slides from a presentation he built with Claude and assumes the old figures are gone from his laptop. In Claude Desktop on third-party (3P), they may still be on disk. The `typed-artifacts/` folder in the application-data directory holds designs and slide decks, the comments on them, and the design systems that users added on the computer. It retains the files of up to 20 of the newest saves of each design or deck, so an earlier save of his deck can still contain the removed slides. In Claude Desktop 20.10192.0 or later, the same applies to each design system, whose newest saves are kept up to the same limit of 20.